**`best.round` says 0. Is that a bug?**

*After three rounds of `/claude-api hillclimb` on our Claude app, `_state.json` shows round 0 as best. It also has no `metrics` key, so maybe the file is broken.*

Neither detail indicates a broken file. `best.round` is 0-indexed and 0 means the baseline, so the unchanged starting point is recorded as best. The missing key is allowed because everything in `_state.json` is optional except the split ids, `train_ids` and `test_ids`, which list the cases in each part of the eval. When `metrics` is omitted, metrics are inferred from the union of grade keys in the results. Add `metrics` or `perf_fields` when you want to override what the report infers from the data.